# Design note: what a session dispatched from Claude Code agent view inherits

Agent view, a research-preview feature opened with `claude agents`, starts background sessions on your behalf. The configuration of those sessions comes from several places, each settled in a different Claude Code release.

## Dispatch defaults given at launch

The flags `--model`, `--effort`, `--permission-mode`, `--allow-dangerously-skip-permissions`, and `--agent` act as defaults for dispatched sessions. An agent view that you have been away from for about an hour can relaunch onto a new build following an auto-update, and v2.1.274 made all five defaults survive that relaunch. Until then only `--cwd` and configuration flags such as `--settings` and `--mcp-config` were kept, which left subsequent sessions without the defaults.

## Choices made in the dispatch input

Version 2.1.299 gave `/effort` and `/fast` a role in the input where you describe new tasks: they set the effort level and fast mode for whatever you dispatch next. Entering `/model`, `/effort`, or `/fast` there without a value brings up a picker.

## Limits on settings sources

A `--setting-sources` restriction did not always reach spawned sessions, which loaded every settings source. Version 2.1.281 carried the restriction to sessions dispatched from agent view and to a session backgrounded with `←` or `/bg`.

## Trust in the directory

Outside the view, v2.1.281 also put a workspace trust check in front of `claude --bg` and the commands that restart a session. Run from a terminal in the session's directory, they show the trust dialog if it has not been accepted. Where no dialog can be displayed, as in a script, they exit with a `Workspace not trusted` error.